**I want my Claude Code plugin to kick in with our review instructions whenever someone asks for a PR review, without them memorizing a command. Possible?**

Yes, write it as a skill. In a Claude Code plugin, a skill is a `SKILL.md` file in its own directory under `skills/`. Claude reads the `description` of every skill, and when a user's request matches one, it loads that skill's instructions and follows them. Save this as `skills/review/SKILL.md`:

```markdown
---
description: Reviews a pull request for style and test coverage. Use when asked to review code.
---

Review the changed files. Report style problems first, then missing tests.
```

People who prefer a command can still run the skill directly. In a plugin named `my-plugin`, that is `/my-plugin:review`.